# Ask the platform desk: "Which AWS route has the model I want?"

*"We run Claude Opus 4.7 on Amazon Bedrock and want a newer model with adaptive thinking, perhaps Claude Opus 5.6 or a Claude Mythos version. An old module of ours also sets `budget_tokens`. What are our options?"*

Start with naming, because Amazon Bedrock and Amazon Bedrock (bedrock-runtime) have separate model lists for adaptive thinking, the mode where Claude chooses for each request whether and how long to reason.

On Amazon Bedrock, the Messages API offers it for Claude Opus 5.5, 5, 4.8 and 4.7, Claude Sonnet 5.5 and 5, Claude Fable 5.1 and 5, Claude Mythos 5.1 and 5, and Claude Haiku 5.5. Opus 5.6 is absent there, as are Opus 4.6, Sonnet 5.6, Sonnet 4.6, Fable 5.2 and Mythos 5.2.

For Opus 5.6, look at bedrock-runtime (Messages API only), Claude Platform on AWS, or Claude Models on Google Cloud (Anthropic managed). Each of the three supports Opus 4.6, 4.7, 4.8, 5, 5.5 and 5.6; Sonnet 4.6, 5, 5.5 and 5.6; Fable 5, 5.1 and 5.2; and Haiku 5.5.

Mythos splits those routes apart. Claude Platform on AWS lists no Mythos model. On bedrock-runtime you find Mythos 5.2 and 5.1, while your current Amazon Bedrock route has 5.1 and 5. The Anthropic managed Google Cloud option lists 5.2, 5.1 and 5, and the Claude API lists those three along with Claude Mythos Preview. To have both Opus 5.6 and Mythos 5.2 on AWS, bedrock-runtime is the route.

The old module needs rework whichever route you take. Adaptive thinking has no `budget_tokens`, so follow the extended thinking migration guide for that code.